A 529 error counts against uptime, while a 429 error does not. The dividing line is whether the error is a server error or a client error: server errors, 529 among them, are recorded as failed requests, and client errors in the 4xx range, 429 among them, are left out. These rules govern the request-based uptime figure on the Claude status page, the success-rate method that Anthropic announced on December 11, 2026.